**Fields on `user.define_outcome`? Which are optional, and what are the limits?**

Besides `type`, the `user.define_outcome` event in Claude Managed Agents (beta) carries three things:

- `description` states the task, for example "Build a DCF model for Costco in .xlsx".
- `rubric` holds the markdown criteria that the grader scores the agent's artifact against. It is required.
- `max_iterations` limits how many iteration loops the agent gets. It is optional, defaults to 3, and has a maximum of 20.

A complete event with an uploaded rubric looks like this:

```json
{
  "type": "user.define_outcome",
  "description": "Build a DCF model for Costco in .xlsx",
  "rubric": { "type": "file", "file_id": "file_01..." },
  "max_iterations": 5
}
```

Dropping the last field would give this outcome the default of 3.